The default time range for a Security posture detection rule is the period since that rule's last completed run, measured by `stored_at`. That name means the time you stored the activity in your security information and event management (SIEM) system. `created_at` is the wrong field for this range, because a Compliance API Activity Feed activity can arrive late. Anthropic's sample queries leave the range out, so add it yourself, and follow a rule's own instructions where it specifies something different.